**Q: Exact PromQL for the Claude Code self-hosted "sessions waiting" alert? Do I edit the namespace?**

No namespace edit is needed. `ClaudeOrchestratorSessionsWaiting` looks like this:

```yaml
- alert: ClaudeOrchestratorSessionsWaiting
  expr: |
    max by (namespace) (
      claude_code_self_hosted_orchestrator_pool_pending_sessions
      and on (instance)
      max_over_time(claude_code_self_hosted_orchestrator_connected[2m]) == 1
    ) > 0
  for: 10m
  labels: {severity: warning}
```

Use it only with on-demand runners, meaning the optional orchestrator process starts runners as sessions queue. In the metric name, `pool` is the word that metric series still use for a self-hosted environment. With `for: 10m`, the count of waiting sessions has to stay above 0 for ten minutes before the alert fires. This applies to Claude Code self-hosted environments, a public beta on Team and Enterprise plans.